The break-trace skill in Anthropic's GL Reconciler plugin (`anthropics/financial-services`) ends its trace path with a step called "Diff the attributes." After the general ledger (GL) record and the subledger record have been fetched, they are lined up on posting date, FX rate and date, account mapping, quantity sign and amount sign. The skill gives its reason directly: "The differing attribute is usually the cause."